# Code review: a gateway entry in `inferenceModels`

This review covers a configuration for Claude Desktop on third-party (3P) that reaches its model through an LLM gateway. `team-default` is a routing alias that the gateway defines, and Claude Desktop can't identify it.

```json
{
  "inferenceModels": [
    {
      "name": "team-default",
      "labelOverride": "Team default",
      "supports1m": true,
      "supportsFastMode": true
    }
  ]
}
```

**Entry form: approved.** An entry may be a bare ID string or an object. The object is right here because optional fields are needed, with `name` holding the model ID.

**`labelOverride`: approved.** The picker can't make a readable name out of a routing alias, so this field supplies one. It changes only the display. Requests to the provider still carry `team-default`, the value of `name`.

**`supports1m`: confirm first.** This field adds a second picker entry with a name ending in **1M** and **1M context window** shown beneath it. Does this deployment accept 1M-token requests for the model? If it doesn't, remove the field, because requests from the 1M entry will fail at the provider.

**`supportsFastMode`: intent check.** With `true`, users can switch on fast mode for this model in Code sessions. Keep it if that option is meant to be offered.

**`behavesAs`: missing.** Add this field and name the Claude model behind the alias, so the picker shows that model's **Effort** control. It also matters if `supports1m` is removed. For an unrecognized ID reached through an LLM gateway, an entry with `behavesAs` and no `supports1m` assumes the context window of the named model.